Specific patents turned up by a freedom-to-operate triage should not be discussed outside privileged channels, because having read about a patent can in some circumstances count in a willfulness analysis down the road. The same concern is one reason a lawyer's copy is marked as privileged and a non-lawyer's copy is presented as research to bring to counsel. This caution comes from the fto-triage skill in the ip-legal plugin of Anthropic's claude-for-legal repository.